**Run now or don't run at all**

Two outcomes for a custom tool call need no approval decision from the client of a Claude Managed Agents session with async tools enabled. A permitted call begins right away, even though the session may still be `running`. A refused call is left unexecuted. The client tells them apart by reading `evaluated_permission` on the `agent.custom_tool_use` event, where `allow` marks the first case and `deny` the second. A third value, `ask`, means that the client has to allow or deny the call itself.